# Pre-launch checklist for long Claude outputs in Python

Run through these items before shipping a feature that asks the Claude API for long responses through the Anthropic Python SDK. A streaming request delivers the response as it is produced, while a non-streaming request waits for the complete message.

1. **Have you considered the streaming Messages API?** It is the option to look at for longer-running requests. A large `max_tokens` value should not be paired with a non-streaming call, because some networks might drop a connection that has been idle for a while. The request can then fail or time out with no response from Anthropic.
2. **Does any non-streaming call raise `ValueError`?** The SDK raises it when it expects a non-streaming request to need more than approximately 10 minutes. Passing `stream=True` disables the error, and so does overriding `timeout` on the client or on the request.
3. **If you silenced that error with `timeout`, is the value long enough?** When the expected latency of a non-streaming request is longer than its timeout, the client ends the connection and retries without having received a response.
4. **Is 5 minutes of silence acceptable for your streams?** By default, a stream that has started fails after 5 minutes without data. Pass `timeout` to `with_options()` for that streaming request to pick another limit, or `None` to have no limit. Setting `timeout` on the client changes the limit for non-streaming requests too.
5. **Do you pass a custom `http_client`?** The SDK sets a TCP socket keep-alive option that reduces the impact of idle connection timeouts on some networks, and a custom `http_client` on the client can override it.